Kenji, an embedded developer, started Claude Code in his IDE on the workshop computer that has his test hardware attached. He is now in another building with a different device and wants to get back into that same session.

His session is a local session. That term covers any Claude Code session in a terminal, in an IDE, or in the Desktop app with **Local** selected. The other kind is a cloud session, which runs on cloud infrastructure instead of the user's machine and keeps going after a laptop is closed.

To reach a local session from another device, Kenji uses Remote Control. Starting a cloud session would not serve his purpose, because it would run on cloud infrastructure and not on the workshop computer.